**`CURL_CA_BUNDLE` and `GIT_SSL_CAINFO` in local Code sessions on macOS**

`CURL_CA_BUNDLE` and `GIT_SSL_CAINFO` give `curl` and `git` a certificate file in local Code sessions of Claude Desktop on 3P (third-party inference) on macOS. These commands don't read `NODE_EXTRA_CA_CERTS`. If they fail certificate verification, set both variables to the path of a separate PEM file in the `env` block of Claude Code managed settings, then quit and reopen Claude Desktop. New managed settings can replace Claude Desktop's policy, including the sandbox, so include `parentSettingsBehavior` in a device's first managed settings. In existing settings, leave that key as it is.